Sorting out his household budget, Arjun is about to paste a full bank statement into Claude Pro, account number and all, followed by the login for his utility portal so Claude can see the whole picture. He reasons that Anthropic has privacy protections, so anything goes.

Anthropic does protect data that users of Claude Free, Pro and Max (and Claude Code with those accounts) share to help improve Claude, but it still recommends being thoughtful about highly sensitive details. The categories it names are financial information such as an SSN, credit card numbers or bank account details; health records or medical information; passwords or private login credentials; and confidential business or personal documents. Arjun's statement and portal login fall into two of those. He can type in his spending categories and amounts instead, leaving out the account number and password.